# Choosing the right archive request: Claude Platform on AWS or Google Cloud

The Claude API's beta operation for archiving a credential stored in a vault is a `POST` with no request body on both cloud platforms below. Both example requests send `anthropic-version: 2026-10-21` and `anthropic-beta: managed-agents-2026-04-01`. The host, the authentication and the place of the workspace ID differ.

**If you use Claude Platform on AWS**, post to:

```
https://aws-external-anthropic.$AWS_REGION.api.aws/v1/vaults/$VAULT_ID/credentials/$CREDENTIAL_ID/archive
```

- The region is part of the host name.
- The workspace travels in a header: `anthropic-workspace-id: $ANTHROPIC_AWS_WORKSPACE_ID`.
- curl signs the request with AWS SigV4 through `--aws-sigv4 "aws:amz:$AWS_REGION:aws-external-anthropic"`, `--user "$AWS_ACCESS_KEY_ID:$AWS_SECRET_ACCESS_KEY"` and `-H "x-amz-security-token: $AWS_SESSION_TOKEN"`.
- Anthropic's example has no `Content-Length` header.

**If you use Google Cloud (Anthropic managed)**, post to:

```
https://claude.googleapis.com/v1/projects/$ANTHROPIC_GOOGLE_CLOUD_PROJECT/locations/global/workspaces/$ANTHROPIC_GOOGLE_CLOUD_WORKSPACE_ID/invoke/v1/vaults/$VAULT_ID/credentials/$CREDENTIAL_ID/archive
```

- The project and the workspace ID are segments of the URL, and the location segment is `global`.
- Authentication is a bearer token from the gcloud CLI: `-H "Authorization: Bearer $(gcloud auth application-default print-access-token)"`.
- Anthropic's example adds `Content-Length: 0`, as does its example for `api.anthropic.com`.

A team that supports both clouds can share the ending of the path, `/v1/vaults/$VAULT_ID/credentials/$CREDENTIAL_ID/archive`, along with the version and beta headers. The base URL and the authentication options need a separate setting for each platform.